Tomás, a freelance data analyst, wrote a skill and a hook for one client's repository. He wonders whether he should package them up properly before going further.

For now, he shouldn't. In Claude Code, skills, agents, hooks and MCP servers all work standalone from a project directory or a home directory, and that arrangement is the right one while it serves a single project or a single person. Tomás fits both descriptions.

The answer changes in three cases: when he wants other people to have the setup, when he wants it installed across several projects, or when he wants to publish versioned releases of it. At that point he should make a Claude Code plugin, which is a directory of those components plus a `plugin.json` manifest that Claude Code loads as one unit.